A team lead maintains an internal troubleshooting note about Claude Code background sessions, and his developers run a mix of versions. Their reports about deleted project folders don't match, so he sorts them by release.

Before v2.1.257, when a working directory was removed during startup, the session seemed to start and then turned up in agent view as a failed row, with the reason `working directory no longer exists or is not accessible`. Later versions don't start the session and report that reason directly.

Before v2.1.281, the same message also covered a folder that was already gone before the session was started. From v2.1.281, that case reports `could not be resolved on disk` instead. For either message, recreating the directory or starting from one that exists resolves it.